**Q: I've run conferences for years and have my own tracker habits. If Claude builds a speaker tracker from Gmail, what does the result look like? One flat list?**

In Claude Academy's example it had several sections. The Speaker Directory listed each person's name, company, session title, time preference and A/V requirements, with bio status color-coded green if submitted and yellow if pending. The Production Overview counted sessions by time slot using automatic formulas. A Technical Production sheet was formatted for the A/V vendor, covering sessions that needed rehearsal, equipment requirements and complexity scores. Materials Tracking listed the 11 speakers who still owed bios, with contact info, sorted by when they were presenting. That layout came from one example prompt about a conference with 38 confirmed speakers.